**`IZoomVideoSDKRawDataPipeDelegate` (Zoom Video SDK for Linux)**

`IZoomVideoSDKRawDataPipeDelegate` is described as the video/share raw data sink in the Zoom Video SDK Linux API reference of the Zoom plugin (anthropics/knowledge-work-plugins). It declares two callbacks. `onRawDataFrameReceived` receives a pointer to `YUVRawDataI420`, the class that holds raw I420 video. `onRawDataStatusChanged` receives a `RawDataStatus`, an enum whose two values are `RawData_On` and `RawData_Off`.

```cpp
class IZoomVideoSDKRawDataPipeDelegate {
public:
    virtual void onRawDataFrameReceived(YUVRawDataI420* data) = 0;
    virtual void onRawDataStatusChanged(RawDataStatus status) = 0;
};

enum RawDataStatus {
    RawData_On,
    RawData_Off
};
```